**BAA + Legacy ZDR on our Anthropic account. Path to EFS?**

Use a new organization. A company that has both a Business Associate Agreement (BAA) with Anthropic and Legacy Zero Data Retention (ZDR) uses Enterprise Frontier Safeguards (EFS) in a new organization, not in its current one.

There's also a step to avoid. On Claude Platform, accepting the EFS terms gives access only to organizations that don't process protected health information (PHI), which can make it tempting to declare the current organization PHI-free. Don't give that confirmation for your current organization. The rule covers both channels: the Verification Portal and your Anthropic account team. Offering EFS to your own customers is in beta and also needs Anthropic's approval.